The Settings group of Zoom Phone endpoints includes read operations for ported numbers, SIP groups and BYOC SIP trunks. The Zoom plugin's granular scopes reference, kept in anthropics/knowledge-work-plugins, assigns each one its own OAuth scope, completed with an `:admin` or `:master` suffix. The scope for BYOC SIP trunks does not contain "byoc" in its name.

```
List ported numbers          phone:read:list_ported_numbers
Get ported numbers details   phone:read:ported_number
List SIP groups              phone:read:list_sip_groups
List BYOC SIP trunks         phone:read:list_sip_trunks
```